Engineers checking a Claude prompt usually reach for inputs that look obvious from their own point of view. Real users do not stay within those inputs, and they use the prompt in ways the engineer never foresaw. This gap explains why a single test, or a few tests with small fixes, counts as a testing trap that engineers routinely fall into.